A translational researcher measured RNA and surface proteins in the same cells, processed everything in R, and moved the result to Python for a joint model. Training finishes, but the results are poor, and some protein values have decimals or fall below zero.

The scvi-tools troubleshooting guide in Anthropic's bio-research plugin describes this case for CITE-seq data. The totalVI model requires raw integer counts for protein data. Seurat's call `NormalizeData(normalization.method = "CLR")`, however, transforms the raw ADT counts, which are the protein counts, so the values passed to totalVI are no longer counts.

The guide lists three symptoms of CLR-normalized protein data: values that are not integers, values that are negative, and model training that produces poor results. The researcher sees all three. The remedy is to give totalVI the raw protein counts from Seurat instead of the normalized ones.